The identity running gcloud matters when you enable the Marketplace service for Claude Models on Google Cloud (Anthropic managed). If `gcloud services enable` can't find that service, there are two fixes: switch to the account that made the Marketplace purchase and retry, or contact the Anthropic account representative. The service can't be skipped, since each calling project must have it on, and it is what attributes the project's usage to the subscription. Its name is `anthropic-managed-claude.cloudpartnerservices.goog`.